A second turn after an advised first turn needs the full assistant content, with no blocks filtered out. In Python, with the Claude API's beta advisor tool pairing a `claude-sonnet-5` executor with a `claude-opus-5-6` advisor, the steps after the first `response` look like this:

```python
tools = [{"type": "advisor_20260301", "name": "advisor", "model": "claude-opus-5-6"}]

messages.append({"role": "assistant", "content": response.content})
messages.append({"role": "user", "content": "Add unit tests."})
response = client.beta.messages.create(
    model="claude-sonnet-5",
    max_tokens=16000,
    betas=["advisor-tool-2026-03-01"],
    tools=tools,
    messages=messages,
)
```

The `tools` list matches the first request. Appending the whole response is what returns the `advisor_tool_result` blocks unchanged.